Slow responses are a valid reason to iterate against an eval, and so is a high bill. When a Claude-powered app gives acceptable answers but takes too long or costs too much, the number to move is latency or cost, and the constraint is that quality must not slip. Such goals come up just as often as the usual one of pushing the quality score up. All three fit eval hill-climbing, the iterative process started with `/claude-api hillclimb`.